Very long claude.ai chats don't have to be fetched in one piece from the Claude Compliance API (Claude Enterprise only). This request asks for a page of 50 messages:

```bash
curl --fail-with-body -sS -G \
  "https://api.anthropic.com/v1/compliance/apps/chats/claude_chat_01H5CWunD7RpVJ5bHa8RCkja/messages" \
  -H "x-api-key: $ANTHROPIC_COMPLIANCE_ACCESS_KEY" \
  -H "anthropic-version: 2026-10-21" \
  --data-urlencode "limit=50"
```

The reply ends with `has_more`, `first_id` and `last_id`. The documented cursor values look like `eyJtc2dfdXVpZCI6...`, so they shouldn't be mistaken for message IDs of the form `claude_chat_msg_...`. The paging parameters that Get chat messages accepts are `limit`, `after_id` and `before_id`.